**Q: Which command-line options does `python -m computer_use` take in the computer-use-best-practices quickstart of Anthropic's claude-quickstarts? I mainly want to switch model and thinking level.**

The README lists four useful flags, and two of them cover what you want:

- `--model {claude-haiku-4-5,claude-sonnet-4-6,claude-opus-4-6,claude-opus-4-7}`
- `--thinking {off,low,medium,high,max}`
- `--max-iters N`
- `--skip-preflight`

`--model` takes one of the four model IDs in braces, and `--thinking` takes one of five settings from `off` up to `max`. `--max-iters` expects a number, while `--skip-preflight` takes no value. A run that picks a model and a thinking level looks like this:

```bash
python -m computer_use --model claude-opus-4-7 --thinking high \
  "open TextEdit and type hello world"
```

This task moves your real mouse and keyboard, so run it in a disposable macOS VM.